When a Claude Enterprise MCP tunnel has an install under a name of its own, copying leak-response commands unchanged would target the default name. Every step and command for that install, on linked pages too, takes the install's own name. For printing certificate authority (CA) fingerprints, that means each Helm install's name and cluster context, or each Docker Compose install's deployment directory. The Helm defaults, used unless a step says otherwise, are the file `values.yaml` and the name `mcp-tunnel`, which is the one being swapped out.